**Making Okta send Claude the same email at provisioning and at sign-in**

Claude needs identical emails from SCIM provisioning and from single sign-on, so changing only the SAML claim or only the SCIM mapping leaves the problem in place. In an Enterprise plan or Console organization using SCIM, edit the email or `userName` source under Provisioning → To App → Attribute Mappings, edit the SAML email attribute or OIDC email claim on the Sign On tab, and click "Save." Confirm that nobody has an empty email field. The safest shared value for both mappings is Okta's canonical email field, `user.email`.